Estimand, co-primary, alpha allocation, conditional power and Monte Carlo interval are meant to appear unexplained in an edited trial forecast report. So are responder difference in percentage points, non-responder imputation, attenuation, winner's curse, tetrachoric correlation and mixture prior. The intended reader comes from pharma development or biostatistics modelling, so Claude is told to use such standard vocabulary without defining it. That terminology rule belongs to the copy-editing prompt (`copyedit_section.md`) of the Clinical Trial Forecast skill in Anthropic's anthropics/life-sciences repository.